**When does the QuickDesign skill leave out "No music score. No subtitles or on-screen text."?**

Only on an explicit request from the user. The QuickDesign skill gives Claude two cases for skipping those lines in a Seedance prompt. One is a user who explicitly asks for music, with phrases such as "with a beat", "cinematic score" or "müzikli". The other is a user who explicitly asks for burned captions, meaning text rendered into the video's pixels, with phrases such as "with subtitles", "altyazılı" or "TikTok-style text overlay". Without such a request, a Seedance reference-to-video prompt that uses `--generate-audio` and contains quoted speech keeps both lines.